Traffic for the `echo` subdomain of the quickstart's tunnel ends up at port 9000 of a container called `hello-mcp`, which runs the sample MCP server. The subdomain and the container have different names, so the proxy needs a mapping between them. With MCP tunnels on Claude Platform (research preview), that mapping is one line of proxy config: the subdomain name on the left, the upstream MCP server URL on the right.

```yaml
routes:
  echo: http://hello-mcp:9000
```

The line sits under the `routes` key of `config/mcp-proxy.yaml`, where every entry follows the same subdomain-to-URL pattern.